The `message_start` event and the `fallback` content block together identify which model answered a Claude API stream that uses server-side fallback, the beta feature that retries a refused request on another model. Read the initial model from `event.message.model`. Whenever a `content_block_start` event carries a block of type `fallback`, replace that value with `block.to.model`. In the Python SDK, where `stream` is the result of the streaming call:

```python
model = None
for event in stream:
    match event.type:
        case "message_start":
            model = event.message.model
        case "content_block_start":
            block = event.content_block
            if block.type == "fallback":
                model = block.to.model
```